**One tool name, four file operations**

Reading a file, replacing text, creating a file and inserting text at a location all arrive from the Claude API text editor tool under the single name `str_replace_based_edit_tool`. The `command` value in the input tells them apart, and `path` says which file is meant. Python code can read both values and dispatch on the first:

```python
def handle_editor_tool(tool_call):
    input_params = tool_call.input
    command = input_params.get("command", "")
    file_path = input_params.get("path", "")

    match command:
        case "view":  # read and return file contents
            pass
        case "str_replace":  # replace text in the file
            pass
        case "create":  # create a new file
            pass
        case "insert":  # insert text at a location
            pass
```

The developer fills in the branches of this skeleton, `handle_editor_tool`.